A plant controller reviewing a draft price asks what past work it leans on. She has seen quotes anchored to an old job that turned out to be quite different.

The quote-build skill in Anthropic's Claude for Manufacturing plugin tells Claude to look for comparables, meaning prior jobs to weigh the new one against, in a set order: the same part number first, then similar parts by material, process and size. For each one, Claude shows what made it comparable and how the new job differs. The skill's examples of differences are the same part at half the quantity, a different finish, and eighteen months of material inflation. The estimator needs those differences to weigh the comparable at all.

Where no comparable exists, Claude is to say so clearly and not produce a confident number off nothing.